Claude Models on Google Cloud (Anthropic managed) and Claude Models on Google Cloud (Google managed) both offer fast mode for Claude Opus 5.6. Fast mode is requested with `speed: "fast"`. If it isn't available for a given Claude Opus 5.6 request, that setting produces an error. Before changing the model ID in code that sends it, confirm that fast mode is available where your requests run.